**Keeping a host app from weakening a credential file mask**

Two protections apply when the app that launches Claude Code supplies a masked credential file through parent settings. First, the proxy won't substitute the real secret for that entry on any platform, because Claude Code turns it into a sentinel-only, whole-file mask whose `injectHosts` list is empty. Second, a stricter mask set on the same path by another source stays in place, because all structured-masking fields, including any extract pattern, get dropped. The entries handled this way are file entries with `mode: mask` under `sandbox.credentials`.